Only verified requests should reach the event logic of a Python webhook receiver for Claude Managed Agents (beta). The Flask route below replies `"invalid signature", 400` when verification fails and logs a deleted memory store otherwise. Install with `pip install "anthropic[webhooks]"` and set `ANTHROPIC_WEBHOOK_SIGNING_KEY`, which `anthropic.Anthropic()` reads from the environment. The gate is `client.beta.webhooks.unwrap()` inside a `try` that catches `standardwebhooks.WebhookVerificationError`.

```python
from flask import Flask, request
import anthropic
import standardwebhooks

client = anthropic.Anthropic()
app = Flask(__name__)


@app.route("/webhook", methods=["POST"])
def webhook():
    try:
        event = client.beta.webhooks.unwrap(
            request.get_data(as_text=True),
            headers=dict(request.headers),
        )
    except standardwebhooks.WebhookVerificationError:
        return "invalid signature", 400

    if event.data.type == "memory_store.deleted":
        print("memory store deleted:", event.data.id)

    return "", 200
```